**Choosing which desktop actions need approval**

Start from the applications available to Claude on the desktop, and ask which tools could cause real effects in them. If a shop or a messaging app is reachable, an ordinary `left_click`, `type` or `key` might be the call that buys or sends. Approval has to be planned this way in the SDK computer toolset (beta, Python and TypeScript) because the gate sees only a tool and its input, with no view of the display. That gate is the `confirm` callable you supply.